**Q: Which Anthropic SDK method starts a Linked billing approval? I can't find one on the Python client.**

There isn't one: no Anthropic SDK covers `auth.claude.com`, so you call it over HTTP yourself. The call is a pushed authorization request, a JSON POST to `https://auth.claude.com/v1/oauth/par` that passes the approval's details from your back end instead of through the browser. The response contains a `request_uri`. In Python you can use `httpx2`, which comes with the Anthropic SDK:

```python
import httpx2

def push(body: dict) -> str:
    response = httpx2.post(
        "https://auth.claude.com/v1/oauth/par", json=body, timeout=10
    )
    if not response.is_success:
        raise RuntimeError(f"Request failed: {response.status_code} {response.text}")
    return response.json()["request_uri"]
```

Here `body` holds the approval fields. Linked billing on Claude Platform is in beta.